**Skill scanning, earlier saves, and Roll back**

Skill scanning in Claude Desktop on third-party (3P) doesn't cover skills and plugins that users saved before an administrator turned scanning on. The app scans such a skill or plugin the next time the user saves it. **Roll back**, which takes the user to an earlier version of a skill or plugin, is different: going back to an earlier version this way doesn't cause a scan.